A manufacturer plans to launch an internal parts-lookup assistant the minute its new workspace is saved. The developer assumes that picking the company's bucket redirects data instantly.

With Enterprise Frontier Safeguards (EFS), in beta on Claude Platform, the bucket selection needs time to take effect. In the meantime, Sealed Safety Data (encrypted prompts, responses and model reasoning) might be sent to Anthropic-managed storage. This holds for newly created workspaces, and also for organizations with a Legacy Zero Data Retention (ZDR) arrangement.

The safe launch sequence is to send only test requests containing nothing sensitive, then watch for the first new object under `slab/` or `safeguards-data/slab/` in the bucket. Real traffic waits until 10 minutes after that object arrives.

One exception exists: an existing **Legacy ZDR** workspace getting its first bucket, where Anthropic retains no more than on Legacy ZDR during the gap.